**Q: We're just flipping a feature flag, with no announcement at all. I'm guessing the marketing part of the product-legal launch review doesn't apply?**

Your guess is correct. Marketing claims is category 7 of the Eight-Category Launch Review Framework in Anthropic's Product Counsel plugin (`product-legal`), and it is auto-skipped when a launch has no marketing component. The framework's examples are a silent launch, an internal feature and a flag flip. When there is marketing, the key question is "Any claims that need substantiation?" The framework doesn't spell out its own checks for this category and instead refers to the marketing-claims-review skill.